**Q: Okta gives us an id_token at login but not when the Claude apps gateway refreshes the session. Is there a setting for that?**

Set `scope_on_refresh: true` in the `oidc` block of `gateway.yaml`. It requires Claude Code v2.1.260 or later on the gateway server. The default is `false`, so the refresh request omits `scope`. When it's `true`, the gateway sends the same scope list as at sign-in while exchanging the refresh token.

Most identity providers return an id_token on every refresh and don't need this. It's for providers that return one only when asked for `openid` again, as Okta documents for its refresh grant. Without an id_token, every refresh depends on the provider's userinfo endpoint accepting the refreshed access token.

If refreshes start failing at `token_endpoint` after you enable it, unset the key.